A single `ToolUnionParam` or `MessageParam` is restored from raw JSON with one call in the Anthropic Go SDK: `param.SetJSON`, available in v1.20.0 or later. Both values are unions themselves, so `UnmarshalJSON` should not run first. If it fills in a variant, that variant is what the SDK sends, and the raw JSON goes unused.

```go
var tool anthropic.ToolUnionParam
param.SetJSON(b, &tool) // no UnmarshalJSON beforehand
```